The volunteer who handles sign-ups for a community garden wants one small app on Val Town. It needs a web form, somewhere to store names, a reminder sent by mail, and a job that runs every week. He wonders whether each of those pieces means hunting down a separate add-on for Claude.

Val Town's Vals plugin, listed in the Claude marketplace, packages two things together: the Val Town MCP server and a set of platform skills. According to the listing, the skills cover HTTP vals, cron/intervals, SQLite, email, OAuth, React UI, third-party integrations and templates. His list lines up with several of these topics: React UI and HTTP vals for the form, SQLite for storage, email for reminders, and cron/intervals for the weekly job. Because the server and skills come bundled, the single Vals plugin brings both.